Starting over looks easiest to the platform lead at a recipe-scaling app. The default key on the Google Cloud Storage bucket behind its Claude workspace no longer matches the original, the team would rather have a different key anyway, and a fresh bucket seems only minutes away.

One step comes before that rebuild. With customer-owned storage for Enterprise Frontier Safeguards (beta), Anthropic checks on every attach that a Google Cloud Storage bucket's default key is the one it had at activation. A team that can't set the key back, or that wants to use another key, should contact its Anthropic account team.

The order is specific: that contact happens before registering a new bucket with a new name and before applying a new setup file from a new empty folder. Meanwhile, any key that objects were written under should stay enabled, since those objects remain encrypted with it.